**A truncated tool call leaves nothing to continue from**

When a reply ends in a tool call that `max_tokens` cut short, the Claude API delivers it but doesn't store it, so its `id` can't serve as `previous_message_id` in a message thread (beta header `message-threads-2026-08-12`). Continuing also fails if the thread has expired, if the reply is still being generated, or if a fallback model produced it. In these situations the continue request returns a 404 with the code `thread_not_found`.